**`count_tokens` and the history-editing check**

`count_tokens` on the Claude API can fail with the same 400 that message requests get from the history-editing check: ``Invalid `signature` in `thinking` block. The block is bound to a different conversation.`` The error, seen on models such as Claude Mythos 5.2 and Claude Opus 5.6, means the system prompt, tool list or an earlier message changed since the block was produced. Sending the identical body again never clears it. The request has to change, either by removing the affected `thinking` blocks or by setting `prefix_mismatch_behavior` to `"drop_block"` under beta `thinking-binding-controls-2026-08-01`.